Markifact's Snapchat Ads MCP, which is offered through the Snapchat Ads by Markifact plugin in the Claude marketplace, builds the parts of a Snapchat advertising effort. According to Markifact's listing, it builds campaigns and ad squads, along with ads in four formats: image, video, story and collection. The listing attaches a condition to this work, which is that every change waits for the user's approval.